Between one Claude API call and the next, a tool loop written by hand in Python has to record what Claude asked for and what the tools returned, in that order. Claude's requests go in as an assistant message containing `response.content`. The outputs follow in a single user message, and if the response held three `tool_use` blocks, that message holds three results. Both are added to the `messages` list ahead of `client.messages.create()`:

```python
messages.append({"role": "assistant", "content": response.content})
messages.append({"role": "user", "content": tool_results})
```

The list named `tool_results` is rebuilt on every pass.